**Q: Which transaction types can I filter a TRES Finance rollup rule on?**

The optional `subtxType` field of a rollup rule takes a value from the TRES Finance FinancialAction enum. The tres-rollup-rules skill in the TRES Finance plugin for Claude Code lists these values:

```
TRACE_TRANSFER, TOKEN_TRANSFER, NATIVE_TRANSFER, DELEGATION, UNDELEGATION,
VEST, UNVEST, VALIDATOR_CREATION, REWARD, COMMISSION, GAS, FEE,
EXCHANGE_WITHDRAWAL, EXCHANGE_DEPOSIT, EXCHANGE_TRANSFER, EXCHANGE_BUY,
EXCHANGE_SELL, EXCHANGE_LOAN, EXCHANGE_SETTLEMENT, REBATE, FIAT_TRANSFER,
BURNED, ROLLUP, ROLLUP_FEE, PLUG, GROUP, FUNDING, INTEREST,
TRANSFER_DELEGATION_REWARD, REEVALUATION, PAYMENT, BANK_DEPOSIT,
BANK_WITHDRAWAL, MINING_REWARD
```

One warning applies to GAS and FEE. For a gas or fee rollup, the skill says to use `fees: ONLY` by itself and leave `subtxType` unset. `ONLY` already selects both GAS and FEE sub-transactions, and adding `subtxType: GAS` is redundant and wrongly drops the FEE ones.